**HTTP 409 from a Claude Tag channel removal**

Status 409 is one of the possible failures when removing a Slack channel from Claude Tag with `DELETE /v1/organizations/claude_tag/slack_channels/{id}`, the beta Remove Slack Channel endpoint of the Claude API. A client handling that status should read `error.details.error_code` from the JSON body. The code that this endpoint pairs with 409 is `slack_channel_set_up_settings_conflict`.